**Q: Newbie here. My orchestrator hands subtasks to Haiku and Sonnet workers, some on AWS and some on Foundry hosted on Azure. Can each worker get its own token allowance?**

Yes, through task budgets (beta), provided the workers use the right versions. Claude Sonnet 5.6, Claude Sonnet 5.5 and Claude Haiku 5.5 are listed on every platform that supports the feature, including Claude Platform on AWS and Microsoft Foundry (hosted on Azure). No other Sonnet or Haiku model is listed, so check which versions your workers call.

Set `output_config.task_budget` on each worker's Messages API request and send the `task-budgets-2026-03-13` header. Two cautions apply to small subtasks: `total` must be at least 20,000 tokens or the API returns a 400 error, and the budget is advisory, so keep `max_tokens` as the hard per-request cap.